A grocery chain has just created the storage for a Claude-based inventory-planning assistant. Its engineer is now clicking through S3, KMS and IAM pages, copying names and ARNs into a spreadsheet by hand.

The CloudFormation template for an Enterprise Frontier Safeguards (EFS) customer-held Amazon S3 bucket reports those values as stack outputs. Four describe the setup in general:

- `BucketName` is the bucket.
- `BucketRegion` is the region of the bucket and key.
- `KeyArn` is the KMS key that encrypts the bucket.
- `TemplateVersion` is the version of the file, with the value "2".

The remaining seven give the ARN of each IAM role that Anthropic uses: `IngestRoleArn`, `ReadRoleArn`, `MaintenanceRoleArn`, `MediaErasureRoleArn`, `VerifyRoleArn`, `TranscriptsRoleArn` and `ReviewRoleArn`. The engineer can fill the spreadsheet from these eleven outputs of the stack, which the customer creates with the file from the **Connect storage** dialog box.